A Claude API response can contain a field that the typed message in the beta Anthropic Rust SDK doesn't define. The value is still readable once the message has been turned into JSON and looked up by key:

```rust
let fields = serde_json::to_value(&message)?;
println!("{}", fields["new_field"]); // null when the field is absent
```

An absent field prints as null. The conversion comes from the `serde_json` crate, which you install like this:

```bash
cargo add serde_json
```